Seating charts and menus for a catering company's iPad app are drafted by Claude, and the developer wants to move that work to Claude Opus 5.5. She expects to type a model ID somewhere and can't find a text field for it.

Claude for Foundation Models, the beta Swift package that brings Claude to Apple's Foundation Models framework on the OS 27 betas, identifies models by `ClaudeModel` values. She passes one through the `name:` argument of `ClaudeLanguageModel`, where `auth` is her credential:

```swift
ClaudeLanguageModel(name: .opus5_5, auth: auth)
```

These compiled-in constants track the Claude API's model IDs, so `.opus5` stands for `claude-opus-5`. A constant also holds its model's capabilities, which the package consults to decide which request fields to send. That matters because a field the model rejects produces a hard error.